**Getting co-browsing code onto a customer's form page**

Before a customer can request co-browsing help, the form page has to fetch the SDK script. The Form Completion Assistant quick start, from the Zoom plugin in Anthropic's knowledge-work-plugins repository, does this with a loader snippet. It builds a script element, turns async loading off, and points it at a URL that includes the app's SDK key, held in `ZOOM_SDK_KEY`. The key lines are:

```javascript
c["async"] = false;
c.src = url;
```

```javascript
loadJs(`https://us01-zcb.zoom.us/static/resource/sdk/${ZOOM_SDK_KEY}/js/2.13.2`);
```

The same snippet defines the global through which the page reaches the Zoom Cobrowse SDK, named `ZoomCobrowseSDK`.